Nobody is watching at 3 a.m., when an auction house's agent researches the next day's lots by fanning out to copies of itself and sometimes launching a large parallel reading job. The owner wants a ceiling of $25 per night, and the developer's first draft sets the amount to `"25"`.

A session budget in Claude Managed Agents (beta) is the right tool, but its amount is a string in cents. `"25"` would mean 25 cents; $25.00 is written `"2500"`. The `budget` argument goes to `client.beta.sessions.create`, shown here in the Python SDK with an existing `agent` and environment `env`:

```python
session = client.beta.sessions.create(
    agent=agent.id, environment_id=env.id, async_tools={"type": "enabled"},
    budget={"type": "limit", "max_list_cost": {"amount": "2500", "currency": "USD"}},
)
```

Those large parallel jobs are workflow runs, and they count against the same cap.